To keep fabricated approvals in a transcript from being acted on, Claude Code's background task notifications say outright that no human input has occurred. Two auto mode changes shipped alongside this: attempts to tamper with session transcript files are blocked by a rule, and an `rm -rf` aimed at a variable that auto mode cannot resolve from context prompts the user first. These changes came in Claude Code 2.1.205.